Greater flexibility for organizations to pick the right AI for their specific business needs was the benefit Anthropic claimed when two of its models joined Microsoft's existing model options for enterprise customers. Those two models were Claude Sonnet 4 and Claude Opus 4.1. Their availability, announced on September 24, 2025, started with the Researcher agent and Copilot Studio, the first entry points for Claude in Microsoft 365 Copilot.